**Q: At what exact point can Claude usage start landing on my customer's bill instead of mine?**

With Linked billing, after two steps are complete. First, someone with the Admin or Billing role in the customer's Claude organization approves your OAuth app on `auth.claude.com`. Second, your back end exchanges the one-time code from that approval for the connection ID and OAuth tokens.

Once both have happened, Anthropic can bill the customer's organization for the requests your back end makes for that customer. So don't treat the approval click as the finish line; complete the exchange too. The customer's organization must be one that pays Anthropic directly. Linked billing belongs to Claude Platform OAuth, which is prerelease beta software that might not be suitable for production use.